When SPIFFE workloads in several namespaces need the Claude API, give every namespace its own Workload Identity Federation rule and its own Anthropic service account, and avoid widening one rule to span them. Within a rule, covering all workloads of a namespace takes a SPIFFE ID cut at the namespace segment with a trailing `*`. For the `inference` namespace, `spiffe://prod.example.com/ns/inference/*` is the value to place in `subject_prefix`.